Showing how a company gets from today's EBITDA to its target across five years calls for a year-by-year table. One such template begins with base EBITDA, gives separate lines to organic revenue growth, pricing, add-on M&A, savings on cost of goods sold (COGS), operating expense (OpEx) optimization and technology investment, and finishes with pro forma EBITDA and margin for each of Years 1 through 5. It is the EBITDA bridge, Step 3 of the value-creation-plan skill in Anthropic's anthropics/financial-services GitHub repository.